**Preparing for tomorrow's meetings across several sites**

Some tasks span more than one website. Meeting preparation is an example: find tomorrow's meetings on a calendar, pick out those with external attendees, visit each attendee's company website, and write a note on what they do. Claude can carry out the whole chain by working across tabs in your browser, where your existing logins apply. This is a multi-site workflow in Claude Code's Chrome integration, started with `claude --chrome`. Pro, Max, Ultra, Team, and Enterprise plans support it, while API key authentication, third-party providers, and WSL don't.